**Reaching the agent while its scripts still work after a stop**

Do you need to wait for scripts to finish before the agent sees new instructions? Not after a stop where your message leaves scripts open. In Claude Managed Agents (beta) with async tools, the agent can read that message while the scripts have yet to end. If the API instead rejects what you send, one cause to check is inference geography: messages are refused during any period in which the workspace doesn't allow the inference geography of the session.